High-level guidance is what the optional `instructions` field (`Instructions` in C# and Go) is for on a Claude Managed Agents dream, a memory-reorganizing job in research preview on the Claude API. Suitable content includes a focus area, material to preserve unchanged, or output conventions for the whole store. Line-level commands such as "change sentence X to Y" generally produce no change, since the pipeline synthesizes from its inputs and does not edit the store's text. A suitable Python value:

```python
instructions="Focus on coding-style preferences; ignore one-off debugging notes."
```